**Q: Our scripts pass `"fastMode": true` through `--settings` on Google Cloud's Agent Platform. It never did anything there, so it's harmless to leave in, correct?**

It is no longer harmless. Claude Opus 5.5 ignored that setting on Agent Platform, but Claude Code 2.1.354 (December 21, 2026) changed it to run Claude Opus 5.6 fast there at double the price, in the `global`, `us` and `eu` regions. Runs with `-p` show no notice, so a script can start costing more silently. Remove the setting if you don't want fast mode.

That release added fast mode for Opus 5.6 on Agent Platform (Vertex) and on Claude Models on Google Cloud (Anthropic managed). It also changed `/fast` in the terminal on Agent Platform to switch to Opus 5.6 where it can run fast.